Claude for Google Workspace, the beta add-on for Google Docs, Google Sheets and Google Slides, keeps a file's existing formatting, according to Anthropic. The company names three behaviors: Claude builds from the deck's theme, it follows the user's heading styles, and it leaves the surrounding formatting intact.